A solar installer's quoting assistant gives Claude a tool that calculates panel output from roof size and angle. The developer plans several rounds of polishing the tool's description, but suspects that the test cases could be passed without calculating anything.

One ablation run settles it. An ablation turns off the mechanism being tuned and runs the eval again. The `/claude-api hillclimb` workflow, which iterates on a Claude app against a fixed eval, uses this test when judging whether an eval is worth climbing: the mechanism must actually drive the score.

So the developer disables the calculator tool and re-runs the same cases. If the score barely drops, the eval isn't measuring the tool, and no amount of tuning its description will show up. In that case she should choose an eval or slice of cases whose score does depend on the calculator.